**Worked example: one bot, five controllers in the Zoom Windows Meeting SDK**

The partner-built Zoom plugin in Anthropic's knowledge-work-plugins GitHub repository includes an architecture guide for the Zoom Windows Meeting SDK. The guide says that real bots typically use multiple controllers. A controller is the object that exposes one meeting feature, and each one comes from `meetingService`. The guide's `SetupAdvancedBot()` function combines five of them:

```cpp
void SetupAdvancedBot() {
    IMeetingAudioController* audioCtrl = meetingService->GetMeetingAudioController();
    audioCtrl->SetEvent(new AudioEventListener());
    audioCtrl->JoinVoip();
    audioCtrl->MuteAudio(0, true);

    IMeetingVideoController* videoCtrl = meetingService->GetMeetingVideoController();
    videoCtrl->SetEvent(new VideoEventListener());

    IMeetingChatController* chatCtrl = meetingService->GetMeetingChatController();
    chatCtrl->SetEvent(new ChatCommandListener());
    chatCtrl->SendChatTo(L"everyone", L"Bot is ready!");

    IMeetingParticipantsController* participantsCtrl = meetingService->GetMeetingParticipantsController();
    participantsCtrl->SetEvent(new ParticipantsEventListener());

    IMeetingRecordingController* recordingCtrl = meetingService->GetMeetingRecordingController();
    if (recordingCtrl->CanStartRawRecording() == SDKERR_SUCCESS) {
        recordingCtrl->StartRawRecording();
    }
}
```

Audio comes first. The bot registers its listener, calls `JoinVoip()`, and then mutes itself with `MuteAudio(0, true)`, which gives it auto-mute on join.

The video block has no call to turn the camera off. According to the guide, video is off by default when the bot joins with `isVideoOff = true`, so the function only attaches a listener.

For chat, a `ChatCommandListener` lets the bot respond to commands, and `SendChatTo()` announces "Bot is ready!" to everyone. The participants listener tracks who joins and who leaves.

Recording is the one conditional step: `StartRawRecording()` runs only when `CanStartRawRecording()` returns `SDKERR_SUCCESS`. The guide's fuller "check availability before use" pattern puts another test ahead of that one, confirming that the controller pointer is non-null before any method is called on it.